An Owner of a Claude Enterprise organization with the HIPAA configuration applied has one switch to set before members can run Claude Code inside the Claude Desktop app. The switch is **Desktop**, found in **Organization settings > Claude Code**, and it is off until an Owner enables it. What it turns on is Claude Code in the Code tab of Claude Desktop, a feature covered under the organization's Business Associate Agreement (BAA) with Anthropic while that configuration is applied.